A design agency has already added a remote MCP server for its asset library on claude.ai. The studio's admin now wants Claude to use that library in Slack channels under one shared account.

The **MCP Connector** credential type for a Claude Tag custom connector does this. An admin signs in once, and the agent then acts as that account. The picker offers a fixed set of providers plus the remote MCP connectors the organization has added on claude.ai, so the asset library's connector is available there. Those remote connectors can use fixed headers instead of a sign-in.

This type has a limit: it can't connect other OAuth APIs. To set it up, a person with the **Owner** role or the **Claude Tag Admin** permission selects **Custom connector** in the **Add a connector** dialog and chooses **MCP Connector** as the **Credential type**.